Three tool calls arrive in one response from `claude-opus-5-6`: two quick lookups and a build that takes minutes, all custom tools. How many messages does your answer take? One. That message carries the two lookup results next to a block for the build that reports the work as still in progress. This block is a running result, a `tool_result` with `status: "running"`, from async tools on the Claude Messages API. The request must also declare the wait tool (`wait_20261101`). Claude Opus 4.8 and newer models accept it, and older ones return a 400 error.